**Firewall allowlist for Claude Desktop sign-in with the Enterprise Admin Console? We use SSO.**

Whenever a user signs in, the device needs to reach these hosts:

- `claude.ai`
- `assets-proxy.anthropic.com`
- `captcha.claudeusercontent.com`
- `hcaptcha.com`
- `*.hcaptcha.com`
- `challenges.cloudflare.com`

Because you use single sign-on, allow these three as well:

- `api.workos.com`
- `auth.workos.com`
- `sso.claude.com`

An organization without single sign-on needs only the first list for sign-in. Neither list is the whole allowlist. Devices also need `api.anthropic.com` at every launch and while Claude Desktop runs, plus the hosts on the Firewall rules list.